Step 1 of tres-invoice-bill-matching, a skill in the TRES Finance plugin for Claude Code, verifies that an ERP is connected by running this GraphQL query:

```graphql
query { integration(first: 50) { results { id integratedApp isErp connectionStatus companyName } } }
```

It keeps the results where `isErp == true` and `connectionStatus == "ACTIVE"`. Rows whose `integratedApp` is empty are ignored, because the API occasionally returns a null row.